An investment committee member looks at rows of margins for individual companies and asks where the top, middle and bottom of the group fall. The comps-analysis skill in Anthropic's anthropics/financial-services repository answers with a statistics block that Claude places after the company data in a comparable company analysis. The skill marks the block as critical for all comparable metrics, meaning ratios, margins, growth rates and multiples. It has five rows, shown here for an example range of B7 to B9:

```
[Leave one blank row for visual separation]
- Maximum: =MAX(B7:B9)
- 75th Percentile: =QUARTILE(B7:B9,3)
- Median: =MEDIAN(B7:B9)
- 25th Percentile: =QUARTILE(B7:B9,1)
- Minimum: =MIN(B7:B9)
```

The rows run from the highest value down to the lowest. `QUARTILE` with the argument 3 gives the 75th percentile and with 1 gives the 25th.